**Q: I'm setting up a Pinecone index for a Claude RAG agent and it wants a "dimension". I assumed I'd have to dig through model spec sheets to find that number. Is there a quicker way?**

No spec sheet is needed. Embed any short string and measure the length of the vector that comes back, because that length is the embedding model's dimensionality. The Claude Cookbook tutorial "Claude RAG agents with LangChain v1", published March 14, 2024, did this in Python with `langchain-community` 0.0.27:

```python
from langchain_community.embeddings import VoyageEmbeddings

embed = VoyageEmbeddings(voyage_api_key="<YOUR_VOYAGE_API_KEY>", model="voyage-2")
vec = embed.embed_documents(["ello"])
len(vec[0])
```

For Voyage AI's `voyage-2` model the result was 1024. `embed_documents` takes a list of texts, so `vec[0]` is the embedding of the single sample string. Run this check before creating the index, since the tutorial passes `dimension=len(vec[0])` to `pc.create_index` on its Pinecone client `pc`.